Because context per request grew roughly 2.6x in six months, more of a Claude Code bill became re-read context. Anthropic argued that this shift makes a cut to cache prices worth more to customers who pay by the token than it would have been half a year before. The price change in question is the one Anthropic introduced with Claude Opus 5.5, which reduced the cost of reading a cached token by 60%.